The slowest 500-document sweep in the Claude for Healthcare contracts skill's model comparison took 590 seconds on the single test laptop, and it belonged to the "fast" model. The README explains the inversion by the retry rounds and rescue work that weak extraction brings on. This model's quotes were rejected and retried, 26% of documents needed rescue, and the facts it missed cannot be seen by the rescue pass. With 72% paraphrase recall and 88% chain resolution in family mode (an amendment family read in one call), haiku is marked not recommended.